Before a notebook in the Claude Cookbooks gets its `registry.yaml` entry, two things come first: Claude is told to read the notebook at the given path so it understands what the notebook contains, and then to confirm that the author is listed in `authors.yaml`. Generating the entry itself is the third and last step. This sequence is set out in the repository's `add-registry` slash command, stored at `.claude/commands/add-registry.md`.